# Division of labor between Claude and its subagents in `/pre-meeting`

Anthropic's Claude for Financial Advisors plugin splits the data gathering of its `/pre-meeting` skill between the main Claude conversation and `source-extract` subagents, each of which queries one system. The skill gives two reasons for delegating. Raw payloads, such as email threads, full holdings tables and an estate look-back, stay out of the main context, so the prep doc is built from one compact block per data source. Extraction also happens for every source at once instead of one after another.

Finding tools remains the main Claude's job. A system counts as connected and callable when its tools appear in the tool list or come back from a `ToolSearch` by the system's own name. That search is needed where `ToolSearch` exists, since tools can be held back until loaded; without it, the list is already complete.

Those findings feed the handoff. Of its system's tools, a read calls only those named to it, by the exact names given, so Claude passes every full name it found, never a guessed prefix and never a shorter list. The dispatch also carries the household identity, the single system to query, the field schema and the review window, or a plain statement that the data has none. A filled schema block comes back. Asking a system's own assistant a question is treated as reading that system.

Identity is not delegated either. Subagents never resolve it: on several candidates or a mismatch they return `IDENTITY MISMATCH` and stop, leaving Claude to show the advisor the candidates, confirm and re-dispatch. Accounts the advisor already confirmed are not questioned twice; Claude resends the confirmed set and notes that titles need not match. Before assembly, Claude verifies that all blocks agree on the household.